**Does the Windsor.ai for Paid Media tool list have anything about destinations, logging in or getting in touch with Windsor?**

It has tools named for all three. Four mention destinations: `get_destinations`, `get_destination_setup_info`, `get_destination_tasks` and `create_destination_task`. Three have names pointing to the user's account or access: `get_current_user`, `get_subscription_url` and `get_windsor_login_url`. The last is `contact_windsor`. The plugin's listing in the Claude marketplace gives these names without describing their parameters or behavior. They sit in the same list as tools such as `get_data`, `list_actions` and `execute_action`.